# Auto mode in the Claude Agent SDK

The Claude Agent SDK uses permission modes to decide which of Claude's tool calls run without asking. One of them is auto mode, whose name in code is `auto`. In this mode a classifier model, a model whose job is to judge proposed actions, reviews things such as shell commands and network requests before they execute. For every action it reviews, the classifier returns one of two outcomes: the action is allowed or it is blocked.

Auto mode is not available everywhere. It has requirements for both the model and the provider, and some models fall outside what it supports. That limit matters even after a session has started, because the SDK lets an application change models in the middle of a session with `set_model()`, `setModel()`, or `applyFlagSettings()`.

When one of those three calls moves an auto-mode session onto a model that auto mode doesn't support, the session's permission mode becomes `default`. This automatic change needs Claude Code v2.1.299 or later.

The practical effect shows up in who makes approval decisions. `canUseTool` is the callback an application supplies to handle tool calls that still need approval. Once the session has dropped to `default` mode, any call that needs approval and matches no allow rule is delivered to that callback. An application that offers model switching inside an auto-mode session therefore needs a `canUseTool` implementation that can decide those calls itself.